The `shopping_agent_sdk` console, part of the Agent SDK runtime in `anthropics/commerce-agents`, lets a developer talk to the shopping agent from a terminal. Run without arguments, it opens a chat with the mock store; with `--once` and a message, it sends one request. Its output shows the reply, every presentation payload as JSON, the tools that were called and the cost.

```bash
python shopping-agent/runtime-agent-sdk/main.py                       # chat with the mock store
python shopping-agent/runtime-agent-sdk/main.py --once "a light tent for two under $250"
```